Claude Desktop v2.19675.1, released on 2026-10-05, contained one user-facing change, and it applied to third-party (3P) deployments. The release gave Chat read-only access to folders that a user adds to a project after installing the update. Folders already attached to a project before the update were not covered automatically. To make one of those older folders usable in Chat, the user adds it to the project again and then starts a new chat.